**Q: Coming from other APIs, I read dated header values as version pins. Is that the job a beta header does on Claude Platform?**

Its job is access. On Claude Platform, a beta header lets you use experimental features and new model capabilities ahead of the point where they join the standard API. Take `managed-agents-2026-04-01`: it is the required beta header for Claude Managed Agents cloud sandboxes, the per-session Linux containers defined by `type: cloud` environments. Those sandboxes are in beta on every supported model, on the Claude API, Claude Platform on AWS, and Claude Models on Google Cloud (Anthropic managed). Read a beta header as your opt-in to something that isn't yet part of the standard API.